The publication of an `axt-verify` release that rebuilds a new leaf version is the signal to upgrade. From that moment, assume your organization's Access Transparency transparency log (beta) can begin writing leaves, its log entries, under the new version at any time. Install the release right away. If you maintain your own verifier instead of using Anthropic's open-source one, it needs two things before the log starts writing the new version: that version's fields, and the rule for which entries to rebuild for a served event.